**Why computer use and browser use entries carry no `name`**

When a Claude API request enables computer use or browser use, a single unnamed item in `tools` brings in several member tools at once, and their membership is fixed. A developer configures `defer_loading` member by member, and places `allowed_callers` and `cache_control` on the entry as a whole. The term for this kind of entry is a client toolset.